**Q: C# API server, Go background jobs. Package and client name for each, for Claude Models on Google Cloud (Anthropic managed)?**

For C#, the client is `AnthropicGoogleCloudClient`, and this command adds its package:

```bash
dotnet add package Anthropic.GoogleCloud
```

For Go, you create the client with `googlecloud.NewClient()` after fetching the package:

```bash
go get github.com/anthropics/anthropic-sdk-go/v2/googlecloud
```

Note the `/v2/` segment in the Go path. Both are SDK clients for Claude Models on Google Cloud (Anthropic managed), and both are in beta. Each one resolves your Google credentials and builds the base URL from your project, location, and workspace ID, so neither service has to put that URL together itself.